A consultant receives an AI-made slide deck from a colleague and gets curious: is one model doing everything behind that tool, and what actually builds the slides?

The tool is Genspark, whose Super Agent launched in early 2025. The Super Agent is model-agnostic by design, which means that different frontier models do different jobs. Within that mix, Claude plays two central roles.

The first is the agent loop itself, the cycle in which a model decides each next step of a task, such as which tool to call. The second is code generation. Behind the AI slides, AI spreadsheets and AI documents that users see, Claude generates the code that produces the final artifact.

So the consultant's deck is the output of code that Claude wrote, inside a system that also gives work to other frontier models.